The meeting recaps that a school administrator gets from Claude vary from week to week: one is a paragraph, the next a long list. She has tried describing her preferred style in more and more adjectives, and once pasted in a single old recap, but she still isn't satisfied.

The Claude Cookbook guide "Summarization with Claude" (August 2024) recommends using at least 2 examples when prompting Claude to summarize. Including several examples in a prompt is called multi-shot prompting, and the guide found it a really good first attempt, worth combining with more advanced techniques. She can pick two recaps she liked and place them ahead of the new material:

```text
Example 1: [earlier minutes, followed by their recap]
Example 2: [earlier minutes, followed by their recap]
Summarize the minutes below in the same way. Don't preamble.
```

Two is the minimum, so she can add more.